The Configuration Interaction Audit in the Claude Security plugin for Claude Code orders its findings by two criteria. One is the exposure of the security mechanism that the option combination affects. The other is distance from the default configuration, meaning how many changes from the defaults are needed to produce the combination. The audit's reasoning is that fewer changes make a combination likelier to be deployed.